An equity research associate wants a compact grid of a company's key numbers that looks tidy on a slide. The fsi-strip-profile skill in the investment-banking plugin of Anthropic's anthropics/financial-services repository includes a sample table built with `slide.addTable()` in PptxGenJS, the JavaScript library it uses for slides. The header row is bold, with white text ('FFFFFF') on a '003366' fill; one header cell reads:

```javascript
{ text: 'Metric', options: { bold: true, fill: '003366', color: 'FFFFFF' } }
```

The table options include:

```javascript
fontFace: 'Arial', fontSize: 10,
border: { pt: 0.5, color: 'CCCCCC' },
valign: 'middle',
colW: [1.8, 1.25, 1.25]
```

The three widths match the columns Metric, FY24 and FY25E, and the light gray border gives the subtle gridlines the skill asks for. Sample rows cover Revenue, YoY Growth, EBITDA, EBITDA Margin, EPS, Market Cap and EV/EBITDA.